**If the agent can answer me, doesn't that prove the whole stack is healthy? Its bash call just sits there. (Self-hosted Claude Managed Agents, Docker Compose.)**

A reply doesn't prove that. Tool calls depend on workers, which poll the environment and run each session in a sandbox container. With no worker polling, the agent still replies, but its tool call never finishes.

The workers log under the Compose service `sandbox`:

```bash
docker compose logs sandbox
```

One cause to look for is a worker that exited because it couldn't reach the Docker daemon's socket. Its message names `CMA_DOCKER_SOCKET`. Set that variable in `.env` to your daemon's socket path, then run `docker compose up -d` again in the terminal you keep for `docker compose`, where `ANTHROPIC_BASE_URL` isn't set to `http://127.0.0.1:8400`.